At an architecture studio, Yuki maintains tools through which a language model browses the firm's drawing storage. She wonders whether what the tools send back is usable when results are huge or when a question turns on a date or a file type.

The MCP Server Evaluation Guide in Anthropic's mcp-builder skill says questions for an MCP server (a server providing tools to an LLM) should stress-test tool return values. A question may elicit large JSON objects or lists that overwhelm the LLM. Questions should require understanding several kinds of data:

- IDs and names
- Timestamps and datetimes (months, days, years, seconds)
- File IDs, names, extensions and mimetypes
- URLs, GIDs and similar values

They should also probe a tool's ability to return all useful forms of data. Yuki writes one question that triggers a very long folder listing and another that hinges on a file's mimetype and timestamp.